**Worked example: asking a report about its software engineering department**

The Claude Academy course "Claude with Amazon Bedrock" tests its Python RAG (Retrieval-Augmented Generation) implementation with one question about a sample report. At this point the report has been split into sections, and `store`, an instance of the course's custom `VectorIndex` class, holds an embedding (a numerical vector) and the text for each section.

The question arrives as plain text, so it first has to be converted into the same embedding format as the stored chunks. Once it is a vector, it can be compared against them. This is step 4 of the five-step flow:

```python
user_embedding = generate_embedding("What did the software engineering dept do last year?")
```

Step 5 passes that vector to `search`, with `2` as the number of chunks wanted:

```python
results = store.search(user_embedding, 2)

for doc, distance in results:
    print(distance, "\n", doc["content"][0:200], "\n")
```

The call returns the two most relevant chunks, ranked by relevance, each with a cosine distance score. Every item in `results` is a (doc, distance) pair, which the loop unpacks into two variables. The chunk's stored text is found at `doc["content"]`, and the slice `[0:200]` limits the printout to the first 200 characters.

The run produced these two matches:

| Rank | Report section | Cosine distance |
|---|---|---|
| 1 | Software engineering | 0.71 |
| 2 | Methodology | 0.72 |

The software engineering section had the lowest distance and was therefore the most relevant match for the question. The methodology section followed at 0.72.